**When the backup model was too busy to step in**

During a traffic spike, Nadia's game-dialogue service shows refusals on requests that a backup model would usually have picked up. Her workaround is a hard-coded model name to try next, which she has to maintain herself.

The beta Messages API supplies the target in the refusal. `stop_details.recommended_model` is the server's suggested retry target, naming the fallback model that the caller can retry directly. It is populated when a fallback attempt could not be made because the fallback model's rate limit was exhausted or the model was overloaded. In every other case it is null, so many refusals won't have one.

In Python, with `message` as the parsed response dict and `body` as the original request dict:

```python
details = message.get("stop_details")
if details and details["type"] == "refusal" and details["recommended_model"]:
    retry_body = {**body, "model": details["recommended_model"]}
```